**A progress indicator or a status line while Claude reasons**

Users of a streaming Claude API app want a sign of life during long reasoning, notably on Claude Opus 5.6 and Claude Sonnet 5.6, where summaries come only after the reasoning ends. For an indicator that shows work advancing, stream the estimated token count. For a status line about the subject at hand, ask for thinking titles as a substitute for summaries, keeping in mind that some blocks get no title. Each of the two is a beta feature.